**I'm writing a tool-use loop against the Claude Messages API in plain shell, no SDK. Which response field should the loop look at after each call?**

Check `stop_reason`. It is a top-level field of the Messages API JSON response, so it needs no nested path, and it is the field to read in tool-use loops. With cURL and `jq`, capture the response and pull out the value:

```bash
# $response holds the JSON returned by https://api.anthropic.com/v1/messages
stop_reason=$(echo "$response" | jq -r '.stop_reason')
```

The filter `.stop_reason` selects the field, and `-r` strips the JSON quotes so your script compares against a bare string. Run the same extraction on each response your loop receives.